Customers & Sales is the fifth chapter of the Confidential Information Memorandum (CIM) structure in the cim-builder skill, part of Anthropic's Investment Banking plugin. It gives a customer overview by number, segment and geography, followed by top customer analysis, which is anonymized if the deal is pre-LOI, meaning before the letter of intent. It also covers customer concentration and retention metrics, the sales process and go-to-market strategy, and pipeline and backlog.